**Finding the requesters behind a connector request in Rust**

Someone reviewing an organization's connector request may want to know which requesters are attached to it. That list comes from `GET /v1/organizations/connector_requests/{directory_connector_id}/requesters`, and the Anthropic Rust SDK returns it as `Page<BetaConnectorRequestRequester>`. The beta call is nested one level below connector requests: it accepts `RequesterListParams` and is the `list` method on `client.beta().organization().connector_requests().requesters()`.

```rust
// requester_params: RequesterListParams; returns Page<BetaConnectorRequestRequester>
client.beta().organization().connector_requests().requesters().list(requester_params).await
```